To tell whether the copy of an eligibility list it holds is still the newest version, a platform that Anthropic has approved compares two identifiers: the `id` of its own version and the `id` the Claude API returns for the latest one. It gets the second value from List Eligibility Lists, the beta User Profiles endpoint that returns versions newest first, by sending `limit=1` with this request:

```
GET /v1/user_profiles/eligibility_lists
```